**I maintain a dozen prompt templates for extraction jobs, all measured on Claude Haiku 4.5. How firm is the 30 percent token increase on Claude Haiku 5.5? I'd rather measure one template and apply its ratio to the rest.**

Treat 30 percent as an approximation. Claude Haiku 5.5 uses the newer tokenizer of Claude 4.7 and later models, which yields approximately 30 percent more tokens for the same input text than Claude Haiku 4.5, but the exact increase depends on what the text contains. Two templates with different content can grow by different amounts, so a ratio taken from one isn't reliable for the others. Recount each prompt on Claude Haiku 5.5, then revisit your `max_tokens` values and cost estimates with the new counts.